How random a model's generated output turns out is something that can be controlled, and one setting governs it. In the evaluation output of the Claude Cookbook's retrieval augmented generation (RAG) guide, dated July 2, 2024, a test answer and its reference agreed on which one: the control over randomness in output generation is called temperature.